**Nineteen plugins for @claude**

Nineteen plugins are listed for the @claude agent (Claude Tag). For project tracking there are asana, jira and linear, and for SQL there are bigquery, redshift and snowflake. Monitoring and incidents are handled by datadog, grafana, pagerduty and sentry. Documents and search fall to confluence, google-drive, notion and enterprise-search, while hubspot and salesforce cover CRM records. The remaining three are claude-tag-data-viz, claude-tag-oncall and claude-tag-troubleshoot. All of them appear in the GitHub repository anthropics/claude-tag-plugins.